A custom Agent Skill is a package you build so that Claude has your domain expertise and organizational knowledge. You can upload it through the Skills API, create it in Claude Code, or add it in claude.ai settings. After it is available in your environment, a supported model such as `claude-opus-5-6` uses it automatically when it is relevant to a request, exactly as it would one of Anthropic's pre-built Skills.